Long technical pages matter to only one helper in a drone-buying guide. The lead agent limits fetched text to 10000 tokens, and the developer assumes the smallest number will win, so that raising the helper's limit to 50000 would be pointless.

That assumption is wrong for Claude Managed Agents. In a multiagent session, domain lists are combined across agents, but `max_content_tokens` (the `web_fetch` cap on fetched text) and `user_location` (the `web_search` location setting) are not. A single value is chosen in this order: the agent's own, then the calling agent's, then the coordinator's.

The spec-sheet helper gets 50000 by setting it on its own entry:

```json
{ "type": "web_fetch", "name": "web_fetch", "enabled": true, "max_content_tokens": 50000 }
```

A helper with no value of its own falls back along that order. Roster entries of the form `{"type": "self"}` follow the coordinator.